In a Claude Managed Agents self-hosted sandbox (an environment created with `config.type: "self_hosted"`, where tools run on your own infrastructure), the worker log is the record of memory store trouble. The SDK `EnvironmentWorker` for Python, TypeScript and Go mounts each attached memory store into the sandbox and keeps it synced in the background. When either step fails, the worker writes the failure to its log and does not report it to the session. Diagnosis of a mount or sync problem therefore starts with the worker's output.